A ticket is bouncing between two people at a furniture-restoration marketplace. The mail administrator says that the account is fine, and the developer says that the self-hosted Claude Managed Agents server is configured correctly. The line in the server log settles who acts next:

```
the server offers no sign-in form this sender can use
```

The mail server isn't offering a sign-in method that the Managed Agents server can use, so the change happens on the mail server. The administrator turns on `PLAIN` or `LOGIN` sign-in there, and either one is enough. A wrong user name or password has a different message, `the server answered 535`. The `check-mail` command shows the sign-in error too, and the developer restarts the Managed Agents server after the fix.